**Q: No review export on hand. What does the review-reputation skill in Anthropic's Small Business plugin do then?**

It falls back to the web: Claude is told to fetch the business's public review pages and read what renders. The skill describes this as useful but partial, because review pages truncate, paginate and reorder their contents. For that reason Claude is instructed to say so in the report's Sources block, the list of what was pulled, rather than presenting a partial pull as complete. The skill's example marks such a line as `Yelp (web, partial)`. Pasting works too. An owner can drop review text straight into the chat, and the skill tags those reviews `[Review]` and uses them like any other input.